Dev, a finance director, has to summarize for his leadership team what Anthropic promises from two Claude features before anyone spends time trying them. He wants the vendor's own words, clearly labeled as such.

The claim appears on the page for Anthropic's Claude for Work webinar about Research and the Google Workspace integration. The page says viewers will "see how Claude transforms from a helpful assistant to a powerful collaborator that delivers insights in minutes." The two capabilities behind that statement are Research, which runs multiple searches across connected internal data and the web, and the Google Workspace integration, which lets Claude search Google mail, calendar and documents. In his summary, Dev can quote the line and attribute it to Anthropic's webinar page, since it is Anthropic's description of its own product.